**Briefing: origin and licensing of the bufo pack in claude-desktop-buddy**

*What it is.* Anthropic's claude-desktop-buddy repository, which shows how maker hardware can connect to Claude Cowork and Claude Code over BLE, ships an example character pack for its ESP32 desk pet. A character pack is a folder of GIFs together with a manifest that links them to the pet's states. The example, found at `characters/bufo`, features a frog called Bufo.

*Where the character comes from.* According to the pack's README, Bufo began as the "bufo pack", a custom emoji set that made its way through tech-company workspaces in the late 2010s. The README describes him as having a reaction face for any situation.

*Who the images belong to.* The GIFs in the pack are taken from the community bufo emoji set at bufo.zone. They fall outside the MIT license that applies to the repository, and the README refers readers to the top-level `LICENSE` file on this.

*How it behaves on the device.* Of the pack's seven states, idle has nine variants. This lets the home screen move among different blinks and glances and avoids repeating one looping clip.

*How it gets installed.* A user can either drag the folder onto the Hardware Buddy window or flash it over USB with:

```bash
python3 tools/flash_character.py characters/bufo
```